**Q: Is `high` enough for a Claude Opus 4.7 research assistant that searches the web and our knowledge base over and over?**

Begin one level above it. For Claude Opus 4.7, the recommended starting effort for exploratory tasks is `xhigh`, and repeated tool calling, detailed web search and knowledge-base search all fall in that group. Coding and agentic work get the same recommendation. Effort sets how many tokens the model spends, so budget for meaningfully higher token usage than at `high`.

The API default for this model is `high`, which means you have to request `xhigh` yourself. In the Python SDK, pass this argument to `client.messages.create`:

```python
output_config={"effort": "xhigh"}
```

Give the request a large `max_tokens` too, so the model has room to think and act across tool calls.